**Q: Our SaaS sets up a tailored Claude Managed Agents agent for each new customer at signup. Files and `ant apply` feel awkward for that. Can I use the SDK?**

Yes. The SDK's `agents.create()` is the in-code equivalent of defining an agent as a file and syncing it with the `ant` CLI's `ant apply` command. It's the right choice when you need to provision programmatically, and automated signup is such a case.

The deciding question is who maintains the definition. For anything a human maintains, such as an internal agent whose prompt your engineers edit, prefer version-controlled files plus `ant apply`.

With the SDK route, the create-once rule still holds. Call `agents.create()` once for each customer, store the agent ID in your database, and reference it in later `sessions.create()` calls. Don't create a new agent on every request that customer makes.